`/regulatory-legal:comments` is the comment-period calendar in the regulatory-legal plugin of Anthropic's claude-for-legal repository. It logs deadlines and surfaces decisions when a comment window opens. The cold-start-interview skill sets it up: Claude explains that the comment deadline for any proposed rule (NPRM) from a watchlist regulator will be logged automatically, then asks whether the user wants these flagged in order to decide on filing a comment. On a yes, the comment-tracker is enabled and a default owner for comment decisions is recorded in the config.